**Whole-block citation in Claude search results**

The minimal citable unit for a `search_result` block is one text block of its `content` array. In the Claude Messages API, supported models such as `claude-opus-5-6` cite entire blocks and not substrings inside them. Consider a block stating both that API keys go in the Authorization header and that the standard tier allows 1000 requests per hour. An answer about authentication alone still gets a `search_result_location` citation whose `cited_text` includes the rate limit sentence, so the field can hold more than the answer used.